A script that captures stdout to read the error message of a failed Claude API request works only with older builds of Anthropic's command-line tool. Before version 2.17.0, `ant` printed that message on stdout; starting with 2.17.0, it appears on stderr. The other failure details, namely the request's method, its URL and the status, go to stderr on either side of that change in the `ant` CLI.